# Questions about screens and messages in Claude Code agent view

Agent view, opened with `claude agents`, shows Claude Code background sessions on one screen. It is in research preview.

**Why is there nothing in the list?**
No session has been dispatched yet. Agent view fills the space with its empty section headers, each followed by a description, and puts a one-line explanation above the input. Enter a prompt in the bottom input and press `Enter` to dispatch the first session.

**Why did my prompt get a `Too short` hint?**
The dispatch input refuses anything shorter than four characters, so that an accidental keystroke can't launch a session. It expects a task description, for example `investigate the flaky checkout test`.

**I have a monitor running. What happens when I press `←` to background the session?**
A running monitor is work that can't move to the background session, so Claude Code shows the `Background this session?` dialog. The dialog names the background work that would be stopped and gives a separate count of the tasks that carry over.

**Do automatic artifact replies continue after backgrounding?**
They don't. If Claude is replying on its own to comments on an artifact, the same dialog appears, and the replies stop if you background anyway. Choosing `Stay` lets the work finish first.

**What does `was carried into this session and not resumed` mean?**
That notice identifies a background subagent that isn't running in the current session. Claude sees it and responds on its own. Read that response, and if the subagent's work is still needed, ask Claude for it.